An alerting rule at a language-tutoring company fires whenever a Claude add-on's newest build is not the one in use. It skips add-ons locked to a build and those that tutors own personally, so the developer is surprised when a tutor reports a stalled edit that nothing flagged.

Claude Enterprise plugins have waiting versions: a version is stored, the served version does not change, and its content scan is pending. During the wait, the Plugins API shows different values for `latest_version_id` and `served_version_id`.

Waiting is not limited to unpinned organization-owned plugins. On a pinned plugin (`served_version_pinned: true`), a version saved in claude.ai can wait too. On a member-owned plugin (`owner.type` of `user`), a version saved in claude.ai or stored by a Git synchronization can wait in the same way. A waiting version might never be served, for example when its scan fails.